**The order of steps for a tool call that needs approval**

Running a custom tool and confirming it afterwards is the wrong sequence in Claude Managed Agents. Some calls require a confirmation first, and a Go client cannot tell which ones without inspecting the event. That is why the permission check sits ahead of both executing the tool and sending its result through the beta method `client.Beta.Sessions.Events.Send`. The field to inspect is `evaluated_permission`. Calls marked `deny` get no execution and no reply, and those waiting on a confirmation are marked `ask`.